Ben, an event planner, tagged Claude in his team's Slack channel and asked for a draft schedule for a client dinner. Minutes later he learns that the venue opens an hour late. His instinct is to post a fresh message in the channel, tag Claude again and explain everything from the start.

With Claude Tag, the product that adds Claude to a Slack workspace as a member, the simpler move is to reply in the thread where Claude is already working. Claude reads each reply posted in that thread, and no new tag is required. Ben writes "The venue opens at seven, so shift everything by an hour" as a thread reply. The same method works for supplying extra context or for steering the work in a different direction.